**Am I right that the Claude Code Action cloud examples all create a GitHub App token, no matter which provider they use?**

Yes. The Claude Code Action example workflows for AWS Bedrock, GCP Vertex AI and Microsoft Foundry with OIDC (OpenID Connect) each contain the same step, with the id `app-token`. It runs `actions/create-github-app-token@v2` and reads the secrets `APP_ID` and `APP_PRIVATE_KEY`:

```yaml
- name: Generate GitHub App token
  id: app-token
  uses: actions/create-github-app-token@v2
  with:
    app-id: ${{ secrets.APP_ID }}
    private-key: ${{ secrets.APP_PRIVATE_KEY }}
```

Its position is also the same in all three examples: it follows the cloud authentication step for AWS, Google Cloud or Azure, and it precedes the step that runs `anthropics/claude-code-action@v1`.